Every night, a recipe website's tagging job sends thousands of dishes to Claude Opus 4.8 with the same long instructions at the top. The developer wants to estimate the bill if the work is submitted in bulk and the repeated instructions are reused, but his numbers come from an old chat message.

The Pricing page of Claude Platform holds the full price list, including batch discounts and prompt caching rates:

https://platform.claude.com/docs/en/about-claude/pricing

For Claude Opus 4.8, the base price is $5 per million input tokens and $25 per million output tokens. The Batch API takes 50% off input and output. With prompt caching, a 5-minute cache write costs $6.25 per million tokens, a 1-hour write costs $10, and a cache read costs $0.50. Cache read prices differ by model, so he should look up each model he compares.